**What Terraform do I need for per-developer `assume_role` in the Claude apps gateway AWS example?**

Three resources, placed beside the task role: the new role that trusts the task role, a copy of the task role's Bedrock invoke policy for it, and a policy letting the task role assume it.

```hcl
resource "aws_iam_role" "bedrock_user" {
  name = "claude-gateway-bedrock-user"
  assume_role_policy = jsonencode({
    Version = "2012-10-17"
    Statement = [{ Effect = "Allow", Action = "sts:AssumeRole", Principal = { AWS = aws_iam_role.task.arn } }]
  })
}
resource "aws_iam_role_policy" "bedrock_user_invoke" {   # same Bedrock policy as the task role's
  role   = aws_iam_role.bedrock_user.id
  policy = aws_iam_role_policy.bedrock_invoke.policy
}
resource "aws_iam_role_policy" "task_assume_bedrock_user" {
  role   = aws_iam_role.task.id
  policy = jsonencode({
    Version = "2012-10-17"
    Statement = [{ Effect = "Allow", Action = "sts:AssumeRole", Resource = aws_iam_role.bedrock_user.arn }]
  })
}
```

You still set `assume_role` with `session_name: email` on the Bedrock upstream, on a gateway running Claude Code v2.1.281 or later. The deployment is a working example, not a supported production one.